After the server's side of the egress gateway is on in a Kubernetes deployment of self-hosted Claude Managed Agents, the sandboxes' side needs to know the server's two Services. List them instead of assuming their names:

```bash
kubectl -n cma-server get svc
```

On a fresh install the output shows `cma-server` and `cma-server-egress`. Open `cma-values.yaml`, add a `gateway` block beneath `egress`, and enter the two listed names there as `serverService` and `serverEgressService`. The switch itself is `egress.mode`, which you change to `gateway`.